# Questions and answers on Morningstar Credit Analytics

**Where does a Claude user find it?**
Morningstar Credit Analytics appears in the Claude marketplace on claude.com, where it can be added to Claude. The summary line under its name is "Structured credit insights and analytics."

**Does Morningstar describe it only in terms of credit?**
No. Morningstar's description says that clients who use the connector can explore coverage across asset classes, and it names funds and equities as examples before adding "and beyond."

**Is analyst research part of the offering?**
Morningstar says so. By its account, forward-looking insights from Morningstar's global analyst teams enhance the cross-asset coverage that clients explore through the connector.

**Which of its tools are named for loans?**
Tools are the named functions that a connector offers to Claude. Three of them in Morningstar Credit Analytics begin with "Loan": `LoanSearch`, `LoanDetails` and `LoanModeUi`.

**What are the newsflash tools called?**
There are two, `get_newsflash_for_loan` and `newsflash_search`. The first mentions a loan in its name and the second does not. Both are written in lowercase with underscores, unlike the three loan tools, which use capitalized words run together.

**Does the marketplace entry explain each tool's inputs?**
The Morningstar Credit Analytics listing presents its tools by name in a bulleted list, with no parameters or individual descriptions beside them.